Sofia, a front-end developer, is reading chat output in Anthropic's email-agent demo and notices a filename wrapped in square brackets after asking for an alert on her boss's urgent mail. She wants to know what the brackets are for.

The demo's listener-creator skill tells Claude to present a newly created listener (a TypeScript file that reacts to email events) with the markdown notation `[listener:filename.ts]`, so that the UI can easily parse and link it. A bulleted list of what the listener will do follows. The skill's example reads:

```markdown
Created listener: [listener:boss-urgent-watcher.ts]

This listener will:
- Monitor emails from boss@company.com
- Use AI to detect urgent emails (not just keywords)
- Send high-priority notifications for truly urgent emails
- Star emails that require immediate action
```

The bracketed text Sofia saw is that reference, carrying the listener's filename after the `listener:` prefix.